Choosing a model through `/model` at the start of each Claude Code session is avoidable. Put an alias or full model ID under the `model` key in a user, project, local or managed settings file, and new sessions use it in place of your account's default:

```json
{
  "model": "claude-sonnet-5"
}
```

Changing models partway through a session remains possible. The choice can be overruled by an admin: an organization default model configured to override user selection wins over a value in user, project or local settings.